**The `kms:ViaService` condition on EFS roles**

`kms:ViaService` is the condition key that ties key use to S3 in the Amazon S3 Terraform file for Enterprise Frontier Safeguards (EFS). The verify, transcripts and review policies each contain this identical statement:

```hcl
{
  Sid       = "EncryptAndDecryptThroughS3"
  Effect    = "Allow"
  Action    = ["kms:GenerateDataKey", "kms:Decrypt"]
  Resource  = aws_kms_key.retention.arn
  Condition = { StringEquals = { "kms:ViaService" = local.s3_via_service } }
},
```

`aws_kms_key.retention` is the KMS key that encrypts the bucket, so those three roles can generate data keys and decrypt with it only through S3. Anthropic publishes this file for review; a customer runs only the one from the **Connect storage** dialog box.